An auction house generates catalog descriptions overnight. Staff want incomplete ones flagged for review and a tally of how much text each lot consumed. The developer's first attempt counts characters and looks for a final period.

Every Claude Messages API response already carries both answers. The `stop_reason` field shows values such as `end_turn`, or `max_tokens` when the request's `max_tokens` limit ended the response. Setting `max_tokens` to `1`, for example, ends the response after one token. The `usage` object reports `input_tokens` and `output_tokens`. A response cut off at that one-token limit includes these fields:

```json
{
  "stop_reason": "max_tokens",
  "usage": {"input_tokens": 42, "output_tokens": 1}
}
```

The nightly job flags any lot whose `stop_reason` is `max_tokens`, reruns it with a higher limit, and adds up the two `usage` numbers for the tally.